The `clear_at_least` setting puts a floor under how many tokens tool result clearing (`clear_tool_uses_20250919`) removes each time it runs. It matters because clearing invalidates cached prompt prefixes on the Claude API, so a clearing should free enough tokens to justify that loss. The setting is optional and has no default value. It goes inside an edit of the beta context editing feature (header `context-management-2025-06-27`), shown here as a Python SDK argument:

```python
context_management={
    "edits": [
        {
            "type": "clear_tool_uses_20250919",
            "clear_at_least": {"type": "input_tokens", "value": 5000},
        }
    ]
}
```